An IT administrator at a pharmaceutical firm keeps an inventory of every connector his colleagues add to Claude, with the names of the tools each one exposes. A scientist has asked to add Clarivate's regulatory content service, and he needs to record what it brings. The Cortellis CMC Intelligence MCP connector, listed in the Claude marketplace, provides a single tool. Its exact name is:

```
Cortellis_CMC_Intelligence_Agent
```

No other tool appears on the listing. The connector as a whole links Claude to Clarivate's human-curated global regulatory CMC content for small molecule and biologic drug products. His inventory entry for Cortellis CMC Intelligence therefore has one line under tools: Cortellis_CMC_Intelligence_Agent, written with underscores between the words.